A real estate site ships a new JSON layout for listing descriptions. A request using it fails with a 429 error, another with a 529, and neither contains any text from Claude. The developer begins stripping fields from the layout, suspecting that it was rejected.

These two errors call for a different response. With structured outputs, the Claude API compiles the JSON output schema, and it can return a 429 or 529 error during that step, before Claude runs. The remedy is to retry later.

Schema rejection looks different: it arrives as a 400 error and is fixed by removing unsupported features or a named nonstandard keyword. The listing service should therefore put requests that got a 429 or 529 back in its queue for a later attempt. "Schema compilation" in Anthropic's structured outputs schema rules explains the causes.